`thinking: {"type": "disabled"}` is rejected by Claude Opus 5.5 with a 400 error at each of its five effort levels. The model's adaptive thinking is always on, with no way to switch it off. Effort, the parameter for how many tokens Claude spends, is therefore the primary control over reasoning and request cost. This Python Messages API call lowers effort and sends no `thinking` field:

```python
client = anthropic.Anthropic()

response = client.messages.create(
    model="claude-opus-5-5",
    max_tokens=4096,
    messages=[{"role": "user", "content": "Summarize these release steps"}],
    output_config={"effort": "low"},
)
```